**I've built a few chat bots on other platforms, and I'm guessing Zoom's dropdowns work the usual way: my bot posts the menu, and I find out what the person chose through a webhook. Is that right?**

Yes, that matches the pattern that the team-chat skill of the partner-built Zoom plugin for Claude gives for dropdown selects with Zoom's Chatbot API. It has three steps. First, the bot sends a card that contains a select (dropdown) element. Second, the user selects an option and submits it, or triggers an action. Third, your code handles the selection via webhook and updates its state. The last step has two parts, so receiving the webhook is followed by recording the change in state. The plugin lives in the anthropics/knowledge-work-plugins GitHub repository.